Olumide inherited a dormant C# prototype for a museum's exhibit guide. Before planning work, he wants to know which Claude models its old client library was aware of and whether it had any support for packaged agent abilities. The project references version 0.1.0 of the Anthropic C# SDK, dated 2025-10-27. That release added the model `claude-opus-4-1-20250805`, support for Claude Sonnet 4.5 and context management features, and support for Agent Skills. It also removed older deprecated models, so references to those need replacing. One caution affects his choice: version 12.26.0 (2026-06-05) marked Claude Opus 4.1 as deprecated. Models that arrived later need a later SDK version; Claude Opus 4.5 support, for example, was added in 10.3.0 (2025-11-24).